**Questions and answers on the statistics template in Anthropic's clinical-trial-protocol skill**

These answers describe Section 9 of a trial protocol as the clinical-trial-protocol skill (anthropics/life-sciences repository) instructs Claude to write it.

*What happens when a trial has several primary endpoints?*
Each one gets stated hypotheses, and the protocol specifies a multiplicity adjustment. Key secondary endpoints get hypotheses if formal testing is planned, with a note on whether testing is conditional on a significant primary endpoint.

*What is required for a binary endpoint, such as the proportion of participants achieving treatment success?*
The protocol states P1, the proportion expected in the control group, and P2, the proportion expected under treatment, both grounded in similar trials. It reports P2 − P1 as the absolute difference and names a chi-square or Fisher's exact test. Two-sided alpha (typically 0.05), power (typically 80%), the allocation ratio, and the per-arm and total sample sizes complete the list.

*How does a time-to-event endpoint differ?*
It rests on each group's median time in months, from which the hazard ratio is calculated. The test is the log-rank test. The protocol also gives the accrual period, the follow-up period, the number of events required, the sample size per arm and the total enrollment target.

*How is the sample size stress-tested?*
Three alternative scenarios each yield a new N per arm: an effect size 20% lower, an effect size 20% higher, and a standard deviation 20% higher. For proportions, the first two scenarios shrink or enlarge P2 − P1 by 20%.

*What does the sensitivity paragraph conclude?*
It calls the proposed sample size "robust to moderate deviations from assumptions" and adds that a substantially different effect size or variance may leave the study underpowered or overpowered.